An extra key in `metadata`, a `source.application` value that you haven't seen, a content block of unfamiliar `type`, a message `role` besides `user` and `assistant`, or any unknown field: none of these is a reason for an AI security server to refuse a request. Skip them and work with what you recognize. Don't extend that skipping to tool arguments in `input`, which still need scanning because they aren't part of the protocol. This is the forward compatibility contract of Inference hooks, available only to Claude Enterprise organizations.